# Memo to a new teammate: your first day with Claude's async tools

Welcome. Your starter task is to run Anthropic's async tool loop tutorial, which takes about 15 minutes. Async tools let an application start slow work, tell Claude that the call is still running, and deliver the real result later. They work only on models that support them, so check the supported-model list in the async tools documentation first.

Two things must be in place on your machine: the latest version of the SDK, and a credential that the SDK can find. Signing in with the CLI gets you one on your own computer. We use Python, but if you try the C# program, install .NET 9 or later.

You will notice that the program never uses the SDK's tool runner. The runner doesn't support async tools, so the loop calls the Messages API directly and handles four jobs itself:

1. Running a slow tool in the background.
2. Answering wait calls.
3. Sending late results.
4. Ending the calls that it stops.

The first lines create the client with more retries than usual:

```python
import anthropic

client = anthropic.Anthropic(max_retries=10)

MAX_WAIT_SECONDS = 600
```

By default the SDK retries a failed request 2 times. Ten retries keep a short API overload from ending the loop while a background call is in progress.

Three tools follow. First comes `run_tests`, the slow custom tool; second is `list_packages`, a quick custom tool that the loop answers right away; the last entry is the wait tool:

```python
{"type": "wait_20261101", "name": "wait", "max_wait_seconds": MAX_WAIT_SECONDS}
```

The program arrives in five parts that belong in one file, in order. Expect no output until the last part is in.